**Q: Setup order for the Daily brief quickstart? I think unpausing the schedule comes last, after a manual test.**

That is right. The Daily brief quickstart for Claude Managed Agents (anthropics/claude-quickstarts) is set up in this order:

1. Create the Slack app through the README's one-click link and get its bot token.
2. Get a GitHub read-only token.
3. Fill in `.env`.
4. Run `agents/setup.sh`.
5. Write `preferences.md` and run `scripts/seed-preferences.sh`.
6. Run `scripts/run.sh`, which checks a run without waiting for the schedule.
7. Unpause the deployment.

The last step exists because `agents/setup.sh` pauses the deployment when it creates it. Manual runs still work while it is paused.